**Q: What does a cache hit cost on the Claude API? A colleague on Fable 5.1 quoted a much bigger discount than I see on my model.**

You may both be right, since the price of a prompt-cache read differs by model and no single figure covers them all. As a multiple of base input price, with dollar prices per million tokens (MTok):

- **0.025×:** Claude Fable 5.2 and Claude Mythos 5.2 ($0.20/MTok); Claude Fable 5.1 and Claude Mythos 5.1 ($0.25/MTok)
- **0.05×:** Claude Opus 5.6 and Claude Opus 5.5 ($0.20/MTok); Claude Sonnet 5.6 and Claude Sonnet 5.5 ($0.10/MTok)
- **About 0.1×:** the other models

Your colleague's model sits in the lowest-multiplier group. Use the rate for your own model when estimating savings or break-even points.